`ant` CLI 1.13.0, released on 2026-06-30, added API support for the `claude-sonnet-5` model. It also added support for the 20260318 web fetch and support tools. Beyond those API additions, this version of Anthropic's command-line tool introduced the global `--workspace-id` flag, which sets the `anthropic-workspace-id` header.